`write:ip_allowlist` lets an Enterprise Admin API key both read and replace the organization's IP allowlist. That makes it unique among the write and delete scopes for these keys, since all the others leave read endpoints uncovered. A key holding it has no need for `read:ip_allowlist` in order to view the current list. The IP allowlist endpoints of the Admin API are in beta.